**Q: I installed a mod in Claude Code at work and nothing happens. How do I find out if company policy blocked it?**

Look in your debug log, which gives the reason when a mod was refused or didn't load. Start a session with `claude --debug` and read it. There are refusal lines for the managed settings `allowManagedHooksOnly` and `disableAllHooks`, and one from the built-in guard, Claude Code's policy mod, for its `allowManagedModsOnly` option:

```text
refused by cc-plugin-sec-default: mods are limited to your organization's by policy (allowManagedModsOnly)
```

In that last case an earlier line says your mod's hooks module `loaded`, so keep reading until you reach the refusal.